A dental-practice software vendor runs two Claude features: a one-shot reply drafter for appointment texts, and an agent that reconciles supplier invoices over many turns. Both could call a stronger model when stuck, and the developer wants to know where that option costs the most to keep around.

The option is the advisor tool, a beta feature on Claude Platform. Its definition adds about 1,000 prompt tokens per request whether or not the executor, the model doing the work, ever consults. That overhead matters most for short, single-request tasks such as the text drafter. The invoice agent fares better: with prompt caching, a multi-turn agent loop pays for the definition at the cache-read price after the first request. That price differs by model. The vendor should turn on prompt caching for the loop and measure the consult rate of each feature.